Dana installed Google Cloud's command-line tool this morning, signed in, and can run its commands. She figures she is now signed in for Claude Code as well and crosses authentication off her list.

One sign-in is still missing. With Claude on Google Cloud (Google managed), there are two separate logins. The first belongs to the gcloud CLI itself:

```bash
gcloud auth login
```

Running `gcloud init` also signs the CLI in. The second is Application Default Credentials, the Google Cloud credentials that Claude Code uses when it calls Claude. Each person sets these up for their own account:

```bash
gcloud auth application-default login
```

Dana has done only the first. She runs the second command, and later, when the Claude Code login wizard asks how she authenticates to Google Cloud, she chooses Application Default Credentials from `gcloud`.